**Each of our CI jobs gets its own fresh runner. Will `ant apply` notice if another job is applying the same repo?**

It won't. The `ant` CLI stops a second `ant apply` only when three things match: the same user, the same machine, and the same lockfile (`claude-lock.json`, which records the Claude API resources your files manage). Jobs on separate runners don't share a machine, so both would proceed.

Limiting CI to one apply at a time is your job. On GitHub Actions, put a concurrency group on the job:

```yaml
jobs:
  apply:
    runs-on: ubuntu-latest
    concurrency: ant-apply # one apply at a time
```

Pair it with `ref: main` on checkout so a queued run picks up the previous run's lockfile commit.